The legal operations manager at a chain of fitness clubs remembers that marketing once posted a page of promises about how the company uses AI, and that a chatbot question reached the chief executive last spring. He isn't sure either matters to the tool he is setting up.

Both come up in setup. Part 4 of the cold-start-interview skill, in the ai-governance-legal plugin of Anthropic's claude-for-legal repository, has Claude ask whether anything has been escalated to the board or C-suite over AI in the last year. It then covers external commitments: whether the company has signed voluntary AI commitments, adopted industry standards or published a customer-facing AI principles page, and whether it publishes an AI transparency report or has public AI principles. The practice profile the skill writes, which every other skill reads, has an "External commitments" line for voluntary commitments, public AI principles and transparency reports, or none.